Following California Consumer Privacy Act (CCPA) developments takes two different methods, according to URL checks from May 2026. Regulations, enforcement and advisories from the California Privacy Protection Agency at `https://cppa.ca.gov/announcements/` arrive mainly through an email list, because no direct RSS URL was found; one can also monitor the page for changes or enter items manually. Enforcement news, press releases and multistate actions from the state's Attorney General come by open RSS at `https://oag.ca.gov/news/feed/729/oag.ca.gov`. Both entries come from the Regulatory Source Catalog for the reg-feed-watcher skill in Anthropic's regulatory-legal plugin (claude-for-legal).